Grader feedback in Claude Managed Agents (beta) takes the form of an explanation. After evaluating an artifact for an outcome, the session's defined target, the grader either summarizes which rubric criteria passed and which failed, or confirms that the artifact satisfies the rubric. The explanation is handed back to the agent for its next iteration. On a DCF model, for instance, it could report that the revenue projection criteria passed and the sensitivity analysis criterion failed.